# Glossary: Closing Stages of a Measured Latency Search on the Claude API

These terms apply when many speed changes to a Claude API workload are weighed on an eval.

**Configuration.** One combination of model, effort and thinking.

**Pass.** A set of configurations run interleaved over the same tasks, always including the baseline (the current setup). A **full pass** covers the whole eval, less any tasks set aside.

**Result.** One of two picks: the fastest eligible configuration costing no more per task than the baseline, and the fastest within the cost limit.

**Share.** How a result's seconds, quality and cost per task shift when a single kept change is removed. Shares may total more or less than the overall gain, since changes affect one another.

**Addition.** A one-time trial, in the passes that measure shares, of each change that the combinations left out and each change the eval has not yet seen. A helpful addition joins the result, and the check is repeated once on that new result.

**Provisional.** The label for a result with fewer than three full passes. Three is the requirement for each result and for the baseline. The final re-run is one of them, and a removal pass is credited to every configuration it runs.

**Indicative.** The label for any other configuration left at a single pass, which is allowed.

**Tied set.** The configurations listed as ties of a result. It supplies the replacement when a result misses the quality bar, or breaks the limit on the second wait (another latency measure), in the final re-run. The next member of the tied set, or the next eligible configuration, is taken and re-run.